Suppose an application on Claude Haiku 4.5 sets a thinking budget with `budget_tokens` and also wants to guarantee that a tool gets called. The Claude API does not support that pairing. Such a request can keep the default, `tool_choice: {"type": "auto"}`, or send `tool_choice: {"type": "none"}`, and nothing else. The restriction comes from the thinking mode: a `budget_tokens` request uses `thinking: {"type": "enabled"}`, the legacy mechanism named manual extended thinking, which is the only thinking mode that Claude Haiku 4.5 offers.